A developer at a patent-search firm keeps adding capital-letter pleas to her prompt: "BE THOROUGH", "THINK FIRST", "DON'T STOP EARLY". She would rather have settings that she can record and hold constant between evaluation runs.

The Messages API has such settings, and the Claude Cookbook's agentic search harness, written with the Python SDK (`anthropic >= 0.111.0`) for `claude-sonnet-5-5`, uses three of them. `effort` and `task_budget` tell Claude how hard to work. `adaptive` thinking tells it how to think.

Parameters like these don't matter for short conversations, but they become load-bearing once an agent makes 30+ tool calls across hundreds of thousands of tokens. The notebook "Reproduce Claude's agentic search benchmark scores in the Messages API" combines them with programmatic tool calling and server-side compaction to reproduce published DeepSearchQA and BrowseComp scores. For a strict BrowseComp reproduction, the exact effort tier comes from the model card.